To reach a site from a delegated agent, a web call has to pass several filters together. In a Claude Managed Agents multiagent session (beta), the site must survive the delegated agent's own settings, the settings of each agent that called it, and whatever the coordinator (the agent leading the session) has configured at present. Permissions narrow to what the allow-lists have in common, and blocks accumulate from all of them. The lists doing this filtering are `allowed_domains` and `blocked_domains` for the `web_search` and `web_fetch` tools.